`prep_course_mode` is the YAML field in which the study-plan skill of Anthropic's claude-for-legal Law Student plugin records how its plan relates to a commercial prep course:

```yaml
prep_course_mode: supplement | replace
```

For a student on such a course, the skill tells Claude to ask a single question, wait for the reply, and have the student choose supplement or replace, never both. The skill's stated reason is burnout: running two full curricula against each other is "how students blow up in week 4."